`/renewal-analysis` is a Claude Code skill built by OpusClip's revenue team and described in Anthropic's case study. A team member runs it as a slash command:

```
/renewal-analysis
```

Claude Code then shows a checklist of uploads: the contract PDF, the admin dashboard screenshot, and the user export CSV. Minutes later, the team has a structured renewal brief with a health scorecard, risk assessment, pricing options, and call prep scripts.